`claude_code.lines_of_code.count` is a Claude Code telemetry metric that measures code additions and modifications. The Claude Code ROI guide in the anthropics/claude-code-monitoring-guide repository rates it low reliability, since lines of code can be misleading: refactoring may reduce the line count while improving quality. The guide's pseudocode isolates added lines per developer with a filter:

```
developerId = user.account_uuid
linesAdded = sum(claude_code.lines_of_code.count{type="added"}) by (developerId)
```